**I'm new to this. Does a trader have to write a query or code to ask Claude a question that spans several asset classes?**

They don't. According to Anthropic's guide "The AI Investment Firm", traders can put cross-asset questions to Claude in plain language. Claude then handles three steps. It pulls prices through market-data connectors, it runs the calculations in code using the pricing tools, and it writes up the result for the trader. One example from the guide is a fixed-income desk asking for bond relative value under a rate shock. The code is part of how Claude works out the answer; the trader's side is the plain-language question and the write-up that comes back.